# House rules for writing JSON output schemas for Claude

These rules cover JSON outputs on the Claude API, where `output_config.format` fixes the shape of Claude's response. The Ruby SDK accepts a class there:

```ruby
class Review < Anthropic::BaseModel
  required :product, String
  required :recommended, Anthropic::Boolean
end

client = Anthropic::Client.new
message = client.messages.create(
  model: Anthropic::Model::CLAUDE_OPUS_5_6,
  max_tokens: 1024,
  messages: [{ role: "user", content: "Summarize: The K2 kettle is great." }],
  output_config: { format: Review }
)
```

**Let the schema set the format.** Leave out any prefilled start of Claude's response. Message prefilling and JSON outputs can't share a request.

**Know what is cached.** Structured outputs on `/v1/messages` have qualified eligibility for zero data retention (ZDR), with restrictions for Covered Models. The schema alone is cached, for optimization, up to 24 hours since its last use. Prompts and responses don't outlive the API response, except under a model's own data retention requirements or where law or combating misuse requires it.

**Keep protected health information (PHI) out of definitions.** The feature is eligible for HIPAA readiness, but cached compiled schemas sit apart from message content and lack its PHI protections. Wherever PHI is handled, none may appear in property names, `enum` or `const` values, or `pattern` expressions. It goes in prompts and responses only, which HIPAA safeguards protect.

**Use the compatible features.** Token counting sizes a request with no schema compilation. Batch processing runs structured outputs at scale for 50 percent less. Streaming returns the output in pieces.